Opening day for a new bakery franchise comes with a checklist, and one item is a fresh team for that store's managers in the company's Claude Enterprise organization. The operations developer wants the store-setup script to handle it.

In the Admin API a team like this is a group, created with `POST /v1/organizations/rbac_groups`. The request supplies a `name` of 1–255 characters, so the script should check the length of generated labels. The Enterprise Admin API key must carry the `write:rbac_groups` scope. With the Python SDK:

```python
import anthropic

client = anthropic.Anthropic()

group = client.beta.organization.rbac_groups.create(name="Riverside Store Managers")
print(group.id)
```

The group starts out with no roles and no members. Putting the managers in is a separate step, done through `POST /v1/organizations/rbac_groups/{rbac_group_id}/members` with the returned ID. Groups exist only for Claude Enterprise organizations, and Claude Console organizations cannot use this endpoint.